To check whether a model can be used for an agent's session, compare its ID with the following set. With version 5 numbering, the IDs are `claude-fable-5-2`, `claude-mythos-5-2`, `claude-fable-5-1`, `claude-mythos-5-1`, `claude-fable-5`, `claude-mythos-5`, `claude-opus-5-6`, `claude-opus-5-5`, `claude-opus-5`, `claude-sonnet-5-6`, `claude-sonnet-5-5`, `claude-sonnet-5` and `claude-haiku-5-5`. With version 4 numbering, they are `claude-opus-4-8`, `claude-opus-4-7`, `claude-opus-4-6`, `claude-sonnet-4-6`, `claude-opus-4-5-20251101` and `claude-haiku-4-5-20251001`. The remaining entry is `claude-mythos-preview`. Together these make up the supported models for sessions (agent instances in an environment) in the Claude Managed Agents beta.